**Adding a promptable offering after starting with internal use**

Take an organization whose Anthropic account team confirmed that it's eligible to run Claude Opus 5.6 under legacy zero data retention (Legacy ZDR). Its internal use and non-promptable offerings needed no further terms with Anthropic, and the same is true for a cloud provider user confirmed by its Anthropic account team. A promptable offering changes that. Unless terms it signed before cover the model, the organization first has to accept the Platform Zero Data Retention terms.